# How to cancel a Message Batch with the Python SDK

The Message Batches API on Claude Platform processes many Messages requests asynchronously as one group, called a Message Batch. A batch that is still processing can be stopped through the cancel endpoint.

**1. Send the cancellation.** Pass the batch ID to `client.messages.batches.cancel`, which returns the batch object.

```python
import time
import anthropic

client = anthropic.Anthropic()
MESSAGE_BATCH_ID = "msgbatch_01HkcTjaV5uDC8jWR4ZsDV8d"

message_batch = client.messages.batches.cancel(MESSAGE_BATCH_ID)
print(message_batch)
```

**2. Read the response.** Right after the call, `processing_status` is `canceling`. An example response for a two-request batch shows the cancellation under way:

```json
{
  "id": "msgbatch_013Zva2CMHLNnXjNJJKqJ2EF",
  "type": "message_batch",
  "processing_status": "canceling",
  "request_counts": {
    "processing": 2,
    "succeeded": 0,
    "errored": 0,
    "canceled": 0,
    "expired": 0
  },
  "ended_at": null,
  "created_at": "2024-09-24T18:37:24.100435Z",
  "expires_at": "2024-09-25T18:37:24.100435Z",
  "cancel_initiated_at": "2024-09-24T18:39:03.114875Z",
  "results_url": null
}
```

Here `cancel_initiated_at` has a timestamp, while `ended_at` and `results_url` remain `null`. Both unfinished requests are still counted under `processing`, and the `canceled` count is 0.

**3. Wait for the cancellation to be finalized.** The polling loop used for normal completion works without changes, because a canceled batch also finishes with the status `ended`.

```python
while True:
    message_batch = client.messages.batches.retrieve(MESSAGE_BATCH_ID)
    if message_batch.processing_status == "ended":
        break
    time.sleep(60)
```

**4. Look at the results.** Requests that were processed before the cancellation might have left partial results in the batch. Stream them with `client.messages.batches.results(MESSAGE_BATCH_ID)` and match each one to its request by `custom_id`, the identifier given to every request when the batch was created.